**I remember the Team and Enterprise computer use beta leaving out Claude Code at first, and I think that changed later. Do I have that right?**

Yes. Anthropic's November 20, 2026 changelog entry on computer use for Claude Team and Enterprise originally excluded Claude Code. An update to the entry dated December 10 announced that computer use, which lets Claude take screenshots and work in approved apps, now also works in Claude Code. Platform coverage differs by surface. In the Code tab of Claude Desktop it works on both Mac and Windows, while for the terminal the update lists only Mac. Anthropic points readers to its Help Center for more details.